**If I write `ctrl+K` with a capital K in Claude Code's keybindings file, that means Ctrl+Shift+K, right?**

No, capitalization carries no meaning there. Claude Code parses key names in `~/.claude/keybindings.json` case-insensitively, which makes `K` the same binding as `k`, and `ctrl+K` the same binding as `ctrl+k`. Your capital letter therefore gives you plain Ctrl+K.

To involve the Shift key, name it as a modifier. Shift plus the letter K is written `shift+k`. Modifiers combine with the `+` separator, so the shortcut that you were after is `ctrl+shift+k`:

```text
K               same as k
ctrl+K          same as ctrl+k
shift+k         Shift + K
ctrl+shift+k    Ctrl + Shift + K
```